`email_updates_from_anthropic_enabled` reports whether an organization allows Anthropic to email its members about new features, tips and offers. The Compliance API returns it from `GET /v1/compliance/organizations/{organization_id}/settings`, and its admin setting is "Email updates from Anthropic". It does not apply to Owners and Primary Owners, nor to other email such as account notices and event invitations. The value also does not reflect a member's own choice to unsubscribe.